`bar-prep-questions`, a skill in the law-student plugin of Anthropic's claude-for-legal repository, tells students to verify their jurisdiction's exam format and subject list against the NCBE's current outline before studying. It calls this "the single most important thing you can get right". The reason it gives is that studying the wrong subject list is the one mistake the skill cannot undo for the student. Should a prep course and the NCBE outline disagree, the skill's advice is to follow the NCBE outline and tell the prep course.